# Worked Example: Four Configuration Questions in One Call

"Multiple Configuration Questions" is Pattern 2 in the interactive-commands reference of the command-development skill, found in the plugin-dev plugin of anthropics/claude-plugins-official. It shows a Claude Code slash command collecting project settings with a single call to AskUserQuestion, the tool that presents a user with questions and selectable options.

The command's YAML frontmatter comes first. As in the reference's other examples, the `allowed-tools` field lists `AskUserQuestion` together with the tool that acts on the answers. This command generates configuration, so that tool is `Write`:

```markdown
---
description: Multi-question configuration
allowed-tools: AskUserQuestion, Write
---
```

Four questions then go into the same call:

1. "Which programming language?" has the header "Language" and offers Python, TypeScript, Go and Rust.
2. "Which test framework?" has the header "Testing" and offers Jest, PyTest, Go Test and Cargo Test, with a note to adapt the options to the language from the first question.
3. "Which CI/CD platform?" has the header "CI/CD" and offers GitHub Actions, GitLab CI and CircleCI.
4. "Which features do you need?" has the header "Features" and offers Linting, Type checking, Code coverage and Security scanning.

Only the fourth question sets `multiSelect: true`, so the call mixes single-select questions with a multi-select one. The `multiSelect` setting controls whether more than one option can be chosen. It suits features because the user may pick any combination of them: none, some or all. The reference advises against it for mutually exclusive choices. Its illustration is "Which authentication method?", which uses `multiSelect: false` because only one method makes sense.

The command closes with the instruction "Process all answers together to generate cohesive configuration."